EFS (Enterprise Frontier Safeguards, in beta) comes as a pair of components, and an eligible organization gets both. The first is customer-owned storage, a bucket that receives Sealed Safety Data: encrypted prompts, responses, and model reasoning. The second is in-house review of Safety Cases, the flagged cases that automated safety monitoring finds. Pick EFS if you want Claude's most capable models and Sealed Safety Data has to sit in your own cloud account.